Clicking a workflow button, adding a document through the Google Drive integration and watching Claude execute code or run a calculation are three things that happen in Claude's official interface. Each maps to one Model Context Protocol (MCP) primitive. The button demonstrates a prompt, the Google Drive integration demonstrates resources, and the code execution or calculation relies on tools working behind the scenes.